**claude.googleapis.com**

`claude.googleapis.com` is Google Cloud's gateway for Claude Models on Google Cloud (Anthropic managed). API requests on that platform are sent to the gateway, which forwards them to Anthropic. Because your network connects to Google Cloud's endpoint, Anthropic's inbound IP addresses, the ranges used to reach the Claude API directly, don't apply to these requests.